Timeouts and retries are the difficult part of a home-made loop that fetches Claude Managed Agents session events over raw HTTP, since a slowly trickling response can keep a `requests` or `httpx` call blocked indefinitely. The recommended route is to let the Python SDK do that work. Its beta client has two methods that read session events and treat timeout and retry sanely: `client.beta.sessions.events.stream()` for streaming and `client.beta.sessions.events.list()` for listing.